**Questions and answers: Claude Code messages and their fixes**

*Claude Code quit and mentioned an interface error. How do I get my conversation back?*
The line `Claude Code exited after an unrecoverable interface error (<error>).` means the terminal interface failed in a way it couldn't recover from, under either the classic or the fullscreen renderer. Launch Claude Code again with `claude --resume`, from the directory you were working in.

*Why does my message go on to talk about renderers?*
That extra sentence is printed only if the fullscreen renderer was starting when the error struck. It says the next launch will use the classic renderer and that `CLAUDE_CODE_DISABLE_ALTERNATE_SCREEN=1` forces classic at any time. The way you enabled fullscreen determines what the next launch actually does.

*A colleague's Claude Code vanished with no text at all. Could it be the same failure?*
It could be on a version earlier than v2.1.236, which exited silently after an unrecoverable terminal interface error.

*How do I get rid of `Agent descriptions are over the 15.0k-token limit`?*
Cut down the `description` frontmatter in your agent files, such as those in `.claude/agents/`, or have Claude trim it. Deleting agent files you no longer use reduces the total as well.

*What do I change when a notification says a hook `needs quotes around a path with a space`?*
Find the `asyncRewake` hook in shell form that runs the script named in the notification, and enclose the path in its `command` in double quotes. Inside a JSON file the quotes are escaped:

```json
"command": "python3 \"${CLAUDE_PLUGIN_ROOT}/hooks/check.py\""
```